From 9 to 36: that is how the skill count changed in one release of an Anthropic plugin for sellers. The additions reach into team pipeline views, inbox sweeps, meeting booking, CRM updates and lead routing, and also into customer health, renewals, stakeholder maps, close plans and deal reviews. The release in question is version 2.0 of the Sales plugin in anthropics/knowledge-work-plugins.